The `1` that `axt-verify` can exit with means verification of your organization's Access Transparency transparency log (beta) failed. Handle it as a security finding, not a transient error to retry: preserve the state file and the output, then report to your Anthropic account representative or Anthropic support at support.claude.com. One cause gets ruled out first. If every new event fails because its inclusion proof does not reproduce the signed root hash, check whether your installed release can rebuild the log's newest leaf version, the format of the log entry derived from each event.